**Where is the local environment editor in Claude Desktop? I clicked a gear icon in the Code tab and just got Edit environment.**

That gear belonged to a saved environment. The local environment editor sits behind the gear on the entry for your own computer, and finding it depends on where the environment selector appears:

- **Under the prompt box:** hover over the first entry under **Local**, which is your computer, and click the gear if one shows up.
- **Above the prompt box:** hover over **Local** itself and click the gear.

With the selector under the prompt box, the gear may never appear. That means the editor isn't available to you, so set the variable another way, such as in a saved local environment for local sessions.